`axt.anthropic.com/<your organization UUID>` is the origin string of an organization's Access Transparency transparency log, a beta feature of Anthropic's Compliance API. Each organization has one log, and that log has one fixed origin. The string never changes for the life of the organization. Signed checkpoints, the short documents that commit to the log's contents, state this origin alongside the log's size and root hash.